A chess-puzzle explainer never mentions thinking in its Claude requests. Its developer notices that answers produced by the backup model, Claude Opus 4.8, arrive without any thinking, and suspects a bug in the retry.

The behavior is expected. The client-side refusal fallback middleware (beta) builds each retry from the original request plus one fallback entry. When the request leaves out `thinking`, the retry gets the fallback model's own default, and the default on Claude Opus 4.8 is no thinking.

To keep thinking after a handover, state it on the request itself:

```json
{"thinking": {"type": "adaptive"}}
```

With that field on the original request and left out of the entry, the retry to Claude Opus 4.8 carries the request's value.